**`Mcp-Session-Id` header (removed)**

`Mcp-Session-Id` was a header of the Streamable HTTP transport in the Model Context Protocol (MCP). Specification revision 2026-07-28 removed it, together with protocol-level sessions on that transport, under SEP-2567. The removal had a direct effect on the list endpoints: `tools/list`, `resources/list` and `prompts/list` stopped varying per connection. Code written for revision 2026-07-28 has no session header to send or read over Streamable HTTP.